A platform engineer who keeps deployment bundles lean asks what the `anthropic` Ruby gem depends on, and whether cloud-provider libraries come along uninvited. The gem's runtime dependencies are four range-pinned gems listed in its gemspec, and `dependency-versions.yml` exercises them across versions.

Optional integrations are handled separately. `aws-sdk-bedrockruntime`/`aws-sdk-core`, `googleauth` and `mcp` are required lazily, inside the helper that needs them. If his code uses such a helper while the gem is missing, the Anthropic Ruby SDK raises a `RuntimeError`/`LoadError` that names the gem to install, and he adds it. That error is deliberately outside the `Anthropic::Errors::Error` family, so a rescue clause for that class doesn't catch it.